The "check each tunnel" procedure belongs to the response to a compromised MCP tunnel in Claude Enterprise. It verifies a tunnel's certificates and tokens, and it divides the work between two people. The engineer who runs the tunnel stack lists the certificate authorities (CAs) that should be on the tunnel. That list goes to an Owner, meaning someone with the Owner or Primary Owner role, who compares it with **Certificates** on the tunnel's page and checks each token. Teams run the procedure when another step of the response sends them to it.